**Q: I'm writing an MCP server and deliberately dropping an older protocol version. If a client asks for it, is that handled differently from a version I've never heard of?**

Both cases get the same treatment. An MCP (Model Context Protocol) server on the Streamable HTTP transport, revision 2026-07-28, that does not implement the requested protocol version MUST respond with `400 Bad Request` and an `UnsupportedProtocolVersionError`. It makes no difference whether the version is unknown to your server or is a known one you chose not to support.

The error has to list the versions your server does support. This error is separate from `HeaderMismatch`, which also uses `400 Bad Request` but applies when the `MCP-Protocol-Version` header disagrees with the version in the body's `_meta`.